**Q: I do billing for a small clinic and I'm new to Claude. A coworker said the ICD-10 Codes plugin only handles diagnosis codes, so it's no use for procedures. Is that right?**

Your coworker is mistaken. ICD-10 Codes is a plugin listed in the Claude marketplace, and its ICD-10 Codes Connector gives Claude access to two complete code sets. One is ICD-10-CM, which holds the diagnosis codes. The other is ICD-10-PCS, which holds the procedure codes. The listing describes both as code sets for medical classification and billing, so procedure coding under ICD-10-PCS falls within what the connector covers alongside diagnosis coding under ICD-10-CM.